Everything Omar's project needed lived on his desktop workstation: the repository, the toolchain, the half-finished branch. He wanted Claude Code to serve that local environment instead of rebuilding it somewhere else, and he had heard of a subcommand for it that his mid-February 2026 install did not offer.

The feature is Remote Control. Claude Code 2.1.51 (February 24, 2026) added the `claude remote-control` subcommand for external builds, enabling local environment serving for all users. Version 2.1.58, released the next day (February 25, 2026), expanded Remote Control to more users. After updating, Omar ran this on the workstation:

```bash
claude remote-control
```

A later release, 2.1.69 (March 5, 2026), added an optional name such as `--name "My Project"`, which sets a custom session title visible in claude.ai/code.